**If I archive the parent vault in Claude Managed Agents, are the tokens inside left dangling and still live?**

Nothing is left dangling. A vault groups the credentials of one end user, and `POST /v1/vaults/{id}/archive` cascades to every credential it contains, so a single request covers the lot and no per-credential calls are needed. The secrets are purged, while the records themselves are retained for auditing. If you subscribe to webhooks, you can watch the cascade happen: alongside `vault.archived`, a `vault_credential.archived` event is emitted for each underlying credential. Vaults are a beta feature and need the `managed-agents-2026-04-01` beta header.